A `user` turn placed after the `tool_result` block is one of two places where a Claude API developer can put instructions so that Claude does not flag them as prompt injection. The other is a mid-conversation system message, which is available only on supported models. Either way, the instructions move out of the tool result itself, because Claude is trained to treat instructions inside tool results as potentially untrusted third-party content.